An engineer at a young logistics startup has a narrow question that general talks never seem to reach, and he wonders whether an online session would let him actually ask it or only let him watch. In the Claude Startup Webinars series, he would have a chance to ask. Every session follows the same format: a short presentation comes first, and live Q&A follows it.

The series is made up of live monthly sessions for Claude Startups members, led by the Anthropic team and partners, on topics startups are working through, such as evals and keeping costs in check. Since the presentation part is brief and the question period happens live, the engineer's best preparation is to write his question down beforehand and bring it to the Q&A portion after the presentation ends.